# Five wrong assumptions about Resumable Messages

Resumable Messages (beta, header `resumption-2026-10-08`) allows a Claude turn to pause and continue over several responses. Developers adopting it can go wrong in the following ways.

**"Any Amazon Bedrock route will do."** Amazon Bedrock and Amazon Bedrock (bedrock-runtime) both have the beta, but neither has it in AWS GovCloud, and bedrock-runtime supports it through InvokeModel rather than Converse. The other platforms with the beta are the Claude API, Claude Platform on AWS, Microsoft Foundry, and Claude Models on Google Cloud in its Anthropic managed and Google managed forms.

**"Automatic resuming covers every SDK call."** With it, the Claude SDK's tool runner and thread helper continue a turn on your behalf. Token counting and the Message Batches API are excluded, and so is a request where you set `thread` (`Thread` in C# and Go) yourself without the thread helper.

**"`usage` always accounts for the whole automatically resumed turn."** It is the turn's total, with one exception: if several models served the turn, `usage` describes the last one, while `usage.iterations` covers each of them.

**"The final response holds the tool calls to run."** At `stop_reason` `tool_use`, the client tool calls to run come from every response of the turn, minus skipped calls. The last response may have no `tool_use` block.

**"Tool results go back with the token."** The request that delivers them omits the token but keeps `resumption` enabled. It adds a new `user` message containing one `tool_result` for each call that was run.